**Two ways to set the AWS region for Claude on Bedrock in Ruby**

A Ruby application calling Claude on Amazon Bedrock's `bedrock-runtime` endpoint can leave the region to its environment or state it in code. This Claude Opus 4.6 example relies on `AWS_REGION` and routes globally:

```ruby
require "anthropic"

client = Anthropic::BedrockClient.new  # region from AWS_REGION

message = client.messages.create(
  model: "global.anthropic.claude-opus-4-6-v1",
  max_tokens: 256,
  messages: [{role: "user", content: "Hello, world"}]
)
```

Using `us.anthropic.claude-opus-4-6-v1` selects US regional routing (CRIS) instead. Either ID should be called with an SDK pinned before API version `2026-10-21`. To fix the region in code, write `Anthropic::BedrockClient.new(aws_region: "us-west-2")`.